**We run Claude Code through Bedrock. How do we turn off the server-side auto mode classifier, and how can I tell which one a session is using?**

Set this environment variable:

```
CLAUDE_CODE_AUTO_MODE_SERVER=0
```

It opts out of the server-side classifier, which became auto mode's default in Claude Code 2.1.278. The changelog lists the opt-out for Bedrock, Vertex, Foundry and gateways, so your setup is covered. Keep in mind that the server-side classifier is the one that does not charge for classifier overhead.

To check a session, run `/status`. Version 2.1.278 added a row there called `Auto mode server`, which shows whether that session's auto mode classifier runs on the server.